**Q: I forked the riv2025 long-horizon agent demo. `make reset` just acts on whatever repo I've checked out, so it's safe to run straight away, yes?**

No. According to LEARNINGS.md in Anthropic's archived repository anthropics/riv2025-long-horizon-coding-agent-demo, the Makefile default points at the original deployment's repository:

```makefile
GITHUB_REPO ?= <ORIGINAL_OWNER>/<ORIGINAL_REPO>
```

`make reset` uses `GITHUB_REPO` to close issues and delete branches. Running it on a different deployment without overriding that variable would affect the wrong repository. LEARNINGS.md recommends one of two fixes: remove the default entirely so that an explicit override is forced, or auto-detect the repository with this GitHub CLI command:

```bash
gh repo view --json nameWithOwner -q .nameWithOwner
```